**What fields does each transcript entry need in a hillclimb `state.json`?**

Each entry is a `Turn`, and the hillclimb state schema (v2) requires two fields on it. That schema is the JSON handoff between the adapter that reads your eval run and the renderer that produces `report.html`. The first field is `role`, which takes one of five values: `"system"`, `"user"`, `"assistant"`, `"tool_call"` or `"tool_result"`. The second is `content`, always a string. What goes in the string depends on the role: markdown for user, assistant and system turns, and the pretty-printed arguments or result for tool turns.

```json
[
  {"role": "user", "content": "List the **open** tickets."},
  {"role": "assistant", "content": "There are two open tickets."}
]
```